Identifying who knows a topic or works on a project draws on several signals, weighted in this sequence: message authors and channel members in chat, assignees in the task tracker, doc authors and collaborators in cloud storage, account owners and contacts in the CRM, and finally email participants. Lower-ranked tools are weighted less but not skipped. The sequence is the people-query priority in source-management, a skill within Anthropic's Enterprise Search plugin.